**Which Claude models accept an effort setting**

Effort, the Claude Platform parameter that trades response thoroughness against token efficiency, is limited to select models. On the Claude API the list is identical for the Messages API and for Managed Agents, so a model that takes effort in one takes it in the other. Cloud platforms such as Amazon Bedrock have their own lists.

The Opus family contributes seven models on the Claude API: Claude Opus 4.5, 4.6, 4.7, 4.8, 5, 5.5 and 5.6. Four Sonnet models qualify, namely Claude Sonnet 4.6, 5, 5.5 and 5.6. Fable is represented by Claude Fable 5, 5.1 and 5.2, and Mythos by Claude Mythos 5, 5.1, 5.2 and Claude Mythos Preview. From the Haiku family there is a single entry, Claude Haiku 5.5.

Claude Opus 4.5 needs separate attention. Of the models whose only thinking mode is extended thinking, no other supports effort. It is also deprecated on Anthropic-operated platforms, while partner-operated platforms fix their retirement schedules themselves.

With a supported model there is nothing to switch on, because effort is always active in both APIs. What differs is where the value goes. A Messages API caller puts it in `output_config.effort` on the request. A Managed Agents developer sets `effort` on the agent's model object, or supplies it in the model override of a session.

The feature is eligible for zero data retention, subject to restrictions on Covered Models, and it is eligible for HIPAA readiness as well.